Choosing an error handling strategy, an algorithm implementation or a data structure is work that gets handed to the user when Anthropic's learning-output-style plugin is active. The same applies to user experience decisions, to design patterns and architecture choices, and to business logic that has multiple valid approaches. In each of these cases the plugin has Claude request that the user write the code.